A platform engineer is moving his team's Claude Desktop on 3P (third-party) settings into an Admin Console deployment. He goes through the model-related settings one by one and stops at the two about catalog information, unsure whether they can move with the rest.

Those keys are `modelCatalogEnabled`, named "Model catalog metadata" in the app, and `modelCatalogUrl`, named "Model catalog URL". Both are in the Connection category, and neither has the Admin Console badge that marks keys which also work with Admin Console deployments. This sets them apart from neighbors such as `inferenceModels` (Model list) and `modelDiscoveryEnabled` (Model discovery), which do carry the badge. He keeps the two catalog keys on a standard route: unless labeled otherwise, a key can be set in an MDM profile or the local configuration file, or returned from a bootstrap server.